**`src_language` and `enable_lid` in Zoom RTMS transcript handshakes**

`src_language` and `enable_lid` are the two controls that Zoom RTMS transcript media handshakes now use, according to the RTMS data types reference in the rtms skill of the Zoom plugin, a partner-built plugin in Anthropic's knowledge-work-plugins repository. The first, `src_language`, holds the fixed requested transcription language. The second, `enable_lid`, is a boolean that switches Language Identification on or off.